**Q: Porting a Claude call to C#. Do I keep passing the model as a string and the messages as role/content dictionaries?**

The Claude API quickstart for the Anthropic C# SDK uses typed objects for both. The model is the constant `Model.ClaudeOpus5_6`, which corresponds to `claude-opus-5-6`, and your prompt goes in a `UserMessageParam` with a `Content` property. Both sit inside a `MessageCreateParams` object that you hand to `client.Messages.Create` and await. Bring in two namespaces, `Anthropic` and `Anthropic.Models.Messages`:

```csharp
using Anthropic;
using Anthropic.Models.Messages;

var client = new AnthropicClient();

var message = await client.Messages.Create(new MessageCreateParams
{
    Model = Model.ClaudeOpus5_6,
    MaxTokens = 1000,
    Messages =
    [
        new UserMessageParam
        {
            Content = "Summarize the rules of chess in one paragraph.",
        },
    ],
});
```

Note the property names `Model`, `MaxTokens` and `Messages`, and that the client class is `AnthropicClient`, created without arguments.